`betas` is an optional List of String argument of the `anthropic_beta_organization_webhooks` data source in the Anthropic Terraform provider. The values listed in it are sent in the `anthropic-beta` header. They are additions and replace nothing: the data source always sends `webhooks-2026-10-07` in that header, and the values from the provider's own `betas` setting are sent as well. Leaving the argument out therefore still results in `webhooks-2026-10-07` being sent.